Twenty Claude models can be made to answer in the shape of a plain JSON schema. The two Haiku models are `claude-haiku-4-5-20251001` and `claude-haiku-5-5`. Sonnet contributes `claude-sonnet-4-6`, `claude-sonnet-5`, `claude-sonnet-5-5` and `claude-sonnet-5-6`. From Opus come `claude-opus-4-5-20251101`, `claude-opus-4-6`, `claude-opus-4-7`, `claude-opus-4-8`, `claude-opus-5`, `claude-opus-5-5` and `claude-opus-5-6`. Mythos adds `claude-mythos-preview`, `claude-mythos-5`, `claude-mythos-5-1` and `claude-mythos-5-2`, and Fable adds `claude-fable-5`, `claude-fable-5-1` and `claude-fable-5-2`. Each of them supports structured outputs with a raw JSON schema.